**How to take the Claude Cookbook customer service agent beyond sample data**

A developer who wants a chatbot that finds customer records, reports on orders and cancels them can start from "Creating a customer service agent with client-side tools", a Claude Cookbook recipe published April 3, 2024. It is written in Python with the `anthropic` library and sets the model to `claude-opus-5-5`. Claude requests a tool, and the application's own code carries out the work. As published, the recipe touches no real records, because every tool returns simulated data.

**Replace the simulated function bodies.** The recipe suggests integrating with your actual customer database and order management system. `get_customer_info` and `get_order_details` currently read hard-coded dictionaries, and `cancel_order` returns `True` for "O1" or "O2" and `False` for any other ID.

**Leave the customer-facing wording to Claude where a short result is enough.** In the recipe's sample run, `cancel_order` produced only a boolean, shown as `true` for order O1. Claude converted it into a sentence telling the customer that order O1 had been successfully cancelled.

**Add tools for more tasks.** The recipe's second suggestion is to widen the range of customer service work with further tools. A new tool needs an entry in the `tools` list passed to `client.messages.create` and a branch in the dispatcher:

```python
def process_tool_call(tool_name, tool_input):
    if tool_name == "get_customer_info":
        return get_customer_info(tool_input["customer_id"])
    elif tool_name == "get_order_details":
        return get_order_details(tool_input["order_id"])
    elif tool_name == "cancel_order":
        return cancel_order(tool_input["order_id"])
```

**Write each definition carefully.** The recipe credits clear tool descriptions and input schemas with enabling Claude to understand and apply its tools. Its three definitions each state what the tool does and what it returns, describe the parameter, and list that parameter under `required`.